**Similar wording, opposite advice on retrying**

Two colleagues at a property-maintenance firm compare screenshots from Anthropic's Verification Portal. Both end in "already linked somewhere else", so they assume that one fix covers both. It doesn't.

"This account is already linked somewhere else" won't change on a retry, because an account can be linked in only one place at a time. Check whether another of your organizations holds the link. To move the account, contact the account team or Anthropic support.

"Claude usage in this subscription is already linked somewhere else" appears when an Azure subscription is verified but not linked. Here one retry is right: leave the Azure setup alone, link the subscription once more, and contact the account team if the message repeats. The exception is a company whose own customers use Claude through its product, which skips the retry and contacts the account team directly.